During a database migration, Samir wants to put his deployed reporting agent on hold, switch it back on afterwards, and then kick it off by hand. His earlier plan was to rebuild the whole setup after each maintenance window.

The Anthropic Python SDK has three action methods for Managed Agents deployments on the beta resource `client.beta.deployments`, and each takes only the deployment ID.

```python
deployment = client.beta.deployments.pause(deployment_id)
deployment = client.beta.deployments.unpause(deployment_id)
run = client.beta.deployments.run(deployment_id)
```

`client` is the SDK client. `pause` POSTs to `/v1/deployments/{deployment_id}/pause`, and its counterpart is named `unpause`, which POSTs to `/v1/deployments/{deployment_id}/unpause`. Both return the `BetaManagedAgentsDeployment`. `run` POSTs to `/v1/deployments/{deployment_id}/run`, and its result has a different type: a `BetaManagedAgentsDeploymentRun`, which represents the run and not the deployment.